A ticketing platform calls Claude from services written in Java, PHP, C# and Go. Before upgrading to a Claude 4.7 or later model, an engineer searches the repositories for the setting that sizes Claude's reasoning, types `budget_tokens`, and finds nothing. He nearly declares the code clean.

The extended thinking parameter is spelled differently in those SDKs:

- In the Java and PHP SDKs it is `budgetTokens`.
- In the C# and Go SDKs it is `BudgetTokens`.

These names all refer to `budget_tokens`, and Claude 4.7 and later models return a 400 error for it. The engineer should search for both spellings. Wherever one appears, he moves that request from extended thinking to adaptive thinking, the migration step for Claude 4.6 and later models, and controls thinking depth with effort.